**If I turn on every security setting, can data still leave the sandbox?**

*I've limited networking, trimmed the tools and added approvals in Managed Agents. So whatever I put in the sandbox is sealed in now, correct?*

No. The security settings in Claude Managed Agents (beta) lower risk, but they do not remove it. One path remains even after that hardening: an agent can put any data it is allowed to read into its own reply or into tool output.

The rule for deciding what to load follows from that. If a piece of data must never leave the sandbox, the place where `bash` and the file tools run, do not put it in the sandbox.